An administrator at a logistics firm, Giorgos Okeke, made his first API call to set up Claude's access for the dispatch team's Slack channel. The call succeeded, yet Claude in that channel could reach nothing new, and he suspected a silent failure.

Nothing failed. Giorgos had called the Create Bundle endpoint of the beta Claude Tag API, `POST /v1/organizations/claude_tag/bundles`. A Bundle is a named set of access that Claude can use in a Slack channel or workspace, made of connectors, Plugins, repositories, credentials and domains. A freshly created Bundle starts empty: it grants nothing, and it is not attached to anything. The 200 response only confirms that the named Bundle now exists, with an `id` beginning `capp_`. Creating it is therefore a first step and changes nothing about what Claude can reach in Slack.